Lightfield's plugin for Claude keeps customer relationship management (CRM) work inside the chat. Its Claude marketplace listing says that users can look up records, filter by any field, track deals through their pipeline and manage their workspace. The listing adds that these things happen without leaving the conversation, so a user works with the Lightfield CRM from where they are already talking to Claude.